Google Workspace SSO for Claude is a configuration in which Google Workspace acts as Claude's identity provider, handling single sign-on (SSO) and automated user provisioning. It applies to Claude Team plans, Enterprise plans, and Console organizations. A Console organization qualifies only if it has a parent organization. Provisioning differs by plan: SCIM provisioning is limited to Enterprise plans and eligible Console organizations, while Team plans can use JIT provisioning.